**Q: Cleanup script loops over a Claude Tag Bundle and deletes every domain entry. A few fail with `domain_read_only`. Would retrying help, or editing them instead?**

Neither will work through this API. The Claude Tag API (beta, Claude Enterprise organizations only) can read a domain entry whose `read_only` field is `true`, which is why those entries appear in your listing. Both an update (`POST /domains/{domain_id}`) and a delete (`DELETE /domains/{domain_id}`) of such an entry return `400` with the error code `domain_read_only`.

Have the script check the Boolean on each entry and skip those where it's `true`. The field is `readOnly` in the Java and PHP SDKs and `ReadOnly` in C# and Go. These entries are read-only because they have a setting the API can't set, such as a condition or their own priority.